Parallel tool calling features in the hypothetical single-agent research example of Anthropic's guide "Building Effective AI Agents." In that scenario, Claude splits the work into parallel searches because the external research does not initially depend on the internal data. It then uses its native parallel tool calling capability to run two tools at once, both via the Model Context Protocol (MCP): a web search tool and a SQL database tool. The guide says the concurrent execution reduces total response time significantly.